A graduate student, Mei, uses Claude Code to run analysis scripts for her thesis. Last week Claude asked before running a shell command and she picked "Yes, and don't ask again". The prompt no longer appears, and she wants to see where that choice was recorded.

The answer is in `.claude/settings.local.json`, the project local settings file that applies only to her in this one project. Whenever Claude requests permission for a Bash command and the user chooses "Yes, and don't ask again", Claude Code stores the approval there as an `allow` rule, which lets the command run without a prompt. An `allow` rule for a Bash command has this shape:

```json
{
  "permissions": {
    "allow": [
      "Bash(npm run lint)"
    ]
  }
}
```

Mei can open the file in her editor to review the approvals she has given.